**Scope of data shared under the Development Partner Program**

The Development Partner Program, through which organizations voluntarily share Claude Code sessions with Anthropic, covers a narrow set of data. Only Claude Code input and output tokens from the first-party Claude API are provided to Anthropic. When the organization uses Anthropic's commercial products, the sharing does not extend to the Claude apps, and it does not extend to API calls that are unrelated to Claude Code.